Two checks come before telling Claude how many tokens a long agentic job should consume. First, the chosen model has to be among the select models that support this, such as Claude Sonnet 5.6 or Claude Opus 5.5, since support is not universal. Second, the Messages API request has to opt in to a beta by sending the header value `task-budgets-2026-03-13`; with the Python SDK this is written as `betas=["task-budgets-2026-03-13"]`. The Claude Platform feature behind both conditions is called task budgets.